The ToolUniverse bundle in the Claude marketplace exposes the capability of ToolUniverse through the Model Context Protocol (MCP). ToolUniverse itself is described in its listing as an ecosystem for creating AI scientist systems from any large language model. The listing states that exposing this capability over MCP enables AI assistants to perform complex scientific tasks.